At a small game studio, testers type short requests such as "check why the inventory screen crashes" into a tool that Darius built on the Claude Agent SDK. They rarely mention which build they are testing, so Darius has been asking everyone to paste the build number into every message. Half of them forget.

Darius can move that job into the `UserPromptSubmit` hook. In the Agent SDK, hooks are callbacks that fire at specific points in the agent loop, and this one fires when a prompt is sent. It is commonly used to inject additional context into prompts. His callback can add the current build number at that moment, so the testers keep writing short requests and the detail still accompanies them. `UserPromptSubmit` works in the Python SDK and in the TypeScript SDK.